**Q: Could someone show a finished-download report end to end, both what I send and what Claude sees?**

Suppose the file finishes while the browser use tool (`browser_toolset_20260801`, Claude API) is running `screenshot`. That result's `content` keeps its normal parts, the image and a text block such as `Screenshot captured.`, and adds a `browser_state` block with every open tab plus the event:

```json
{
  "type": "browser_state",
  "tabs": [
    { "tab_id": "tab-1", "title": "Documentation", "url": "https://example.com/docs" },
    { "tab_id": "tab-2", "title": "Pricing", "url": "https://example.com/pricing", "active": true }
  ],
  "state_changes": [
    {
      "type": "download_completed",
      "download_id": "dl-1",
      "url": "https://example.com/pricing/price-list.csv",
      "path": "/home/user/downloads/price-list.csv",
      "size_bytes": 48213
    }
  ]
}
```

Claude never gets the JSON directly. It reads `Screenshot captured.`, a blank line, and then a line that the API writes:

```text
Download completed with download_id: dl-1, URL: "https://example.com/pricing/price-list.csv". Saved to "/home/user/downloads/price-list.csv". Size: 48213 bytes.
```